A brand manager is about to load her company's messaging and style material into an outside AI platform, and she wants to know how the vendor weighed safety when picking its technology. For Copy.ai, a go-to-market AI platform that runs many capabilities on Claude, co-founder Chris Lu addressed this in Anthropic's case study. "We take security and ethics extraordinarily seriously," he said, explaining that the company recognizes the trust clients place in it by putting their brand information into its systems. That trust was his reason for the priority. Lu stated: "Security and responsible AI were first and foremost when we chose AI technology, and Claude's robust features have consistently exceeded our expectations." The judgment about exceeded expectations is Lu's own, made on Copy.ai's behalf.